**Q: Already have my own script. Which config key makes Claude Code run it as the status bar?**

Use the `statusLine` field. Put it in your user settings at `~/.claude/settings.json` (where `~` is your home directory) or in project settings. Set `type` to `"command"`, which means "run this shell command", and point `command` at your script:

```json
{
  "statusLine": {
    "type": "command",
    "command": "~/.claude/statusline.sh"
  }
}
```

The `command` value can be either a script path, as shown here, or an inline shell command. In both cases Claude Code sends JSON session data to it on stdin and displays what it prints in the status line at the bottom of the interface. If you point to a Bash script file, make sure it is executable.